A paralegal at a small firm has been asked to write a one-page cheat sheet so the attorneys know how to open, find, change and shelve client files in their AI setup. How many commands does he need to cover?

Five. The matter-workspace skill in the privacy-legal plugin of Anthropic's claude-for-legal repository manages matter workspaces, which hold one client or engagement's context apart from the rest. A slug is the matter's short name.

```
/privacy-legal:matter-workspace new <slug>
/privacy-legal:matter-workspace list
/privacy-legal:matter-workspace switch <slug>
/privacy-legal:matter-workspace close <slug>
/privacy-legal:matter-workspace none
```

`new` creates a matter and runs a short intake. `list` shows matters with their status and active flag. `switch` sets the active matter, and `close` archives one. `none` detaches from any active matter so the attorney works at practice level only. The skill dispatches on the first word of the arguments.